**Q: My MCP server runs over stdio and keeps one browser instance in memory for as long as the process lives. Does removing sessions kill it?**

No. Under SEP-2567 (Sessionless MCP via Explicit State Handles, created 2026-03-11), stdio servers like yours are not mechanically broken in their default deployment. The process lifetime still exists, so one in-memory browser per process keeps working with a stdio client that spawns one process. Stdio servers never had the `Mcp-Session-Id` header, so its removal does not affect them either.

The SEP still says such servers SHOULD NOT rely on process-lifetime state and SHOULD migrate to explicit state handles. A handle is an ID that your server mints and returns from a tool, and the model then passes it to each later call that needs the same state.